Claude can't change a Claude Code settings file with its file tools while the write block is on, even when the file sits inside a working directory, and adding more directories doesn't help. The reason is that a settings file could lift the block, so such edits are left to you. Certain other files belonging to Claude Code still accept writes, among them the scratchpad, plan files, `.md` files in the project's auto memory, and a background session's `tmp` directory. These rules come with `permissions.blockWritesOutsideWorkingDirectories`, which requires v2.1.314 or later.